`Model.CLAUDE_OPUS_5` is an example of a well-typed constant in the Anthropic Java SDK, and constants of this kind should be your default. Using them gives you auto-complete and deprecation warnings. The alternatives are the `of(...)` factory method, which accepts any string, and the `String` overloads on builder methods, which call it. Those are primarily meant for an undocumented or not yet supported value while you wait for an SDK release that includes it.

```java
import com.anthropic.models.messages.MessageCreateParams;
import com.anthropic.models.messages.Model;

MessageCreateParams params = MessageCreateParams.builder()
    .model(Model.CLAUDE_OPUS_5)
    .maxTokens(1024L)
    .addUserMessage("Hello, Claude")
    .build();
```